**Once my driver's `get_page_text` returns, is that string final, or do I get a chance to alter it?**

You get one in an after hook. With the browser toolset in Anthropic's Python and TypeScript SDKs (beta), an overridden `execute` receives the member's result from the parent's `execute` and may return something different. This Python subclass passes page text through `redact`, a function you write yourself, and leaves other results untouched:

```python
class RedactingBrowser(MyBrowser):  # MyBrowser is your driver class
    def execute(self, context, name, input):
        result = super().execute(context, name, input)
        return redact(result) if name == "get_page_text" else result
```

Overriding `execute` also makes the SDK treat all members (the browser actions Claude can call) as implemented, so use `configs` to switch off those that `MyBrowser` can't serve.